# How To: Improve a RAG System with the Contextual Embeddings Guide

The Claude Cookbooks guide "Retrieval Augmented Generation with Contextual Embeddings" teaches a technique for improving the performance of a retrieval-augmented generation (RAG) system. It is one of the guides in the `capabilities` directory of the GitHub repository anthropics/claude-cookbooks.

**Step 1: Check whether the problem applies.** Documents in a traditional RAG system are typically divided into smaller pieces, called chunks, to make retrieval efficient. Many applications are served well by this. Trouble can arise when individual chunks lack sufficient context, and that is the situation this guide addresses.

**Step 2: Understand the fix.** With Contextual Embeddings, relevant context is added to every chunk first, and the embedding step comes afterward. The order matters to the definition: the context goes in before embedding.

**Step 3: Open the notebook.** Navigate to the guide's directory and follow the instructions in this file:

```
guide.ipynb
```

The same procedure applies to every guide under `capabilities`.

**Step 4: Work through the retrieval methods.** The guide shows how to use contextual embeddings together with three methods to improve performance: semantic search, BM25 search, and reranking.

**Step 5: Reproduce the experiments.** Like the other Capabilities guides, this one is self-contained. All the necessary code, data, and evaluation scripts are included, so its examples and experiments can be reproduced from the materials that come with the guide.